With `prefix_mismatch_behavior` (under `thinking.block_binding`) in `"error"` mode, the Claude API was observed to return a 400 after a file or stored memory was taken out of a running conversation's opening message or out of `system`. The removal counts as an edit, and it invalidates all thinking produced earlier in that conversation. New conversations avoid the problem by delivering untrusted files in a `tool_result` block from the start.